**Test plan: a Terraform change that disables `delete_repository`**

*Scope.* The agent is a Claude Managed Agents (beta) agent managed with the Terraform provider as an `anthropic_beta_agent` resource. It connects to a GitHub Model Context Protocol (MCP) server declared under the name `github`. The change edits the resource's `tools` argument:

```hcl
tools = [
  {
    mcp_toolset = {
      mcp_server_name = "github"
      configs = [
        { name = "delete_repository", enabled = false },
      ]
    }
  },
]
```

*Case 1: shape.* Terraform expresses the toolset as a nested `mcp_toolset` object. Confirm that nobody pasted the JSON form, which marks the entry with `"type": "mcp_toolset"`.

*Case 2: only one tool is blocked.* The block has no `default_config`, which is intended. With it omitted, the server's other tools stay enabled and only `delete_repository` is off. Adding `default_config = { enabled = false }` would flip the baseline and disable every tool not explicitly enabled.

*Case 3: entry keys.* `default_config` sets the default for the server's tools, while `configs` holds one entry per tool. Each entry may use `name`, `enabled` and `permission_policy`, and nothing more. Verify that `name` is the bare tool name as the server reports it, with no server prefix added.

*Case 4: dangling toolset.* Change `mcp_server_name` to `githib`. Expected result: the API rejects the agent definition, because the toolset refers to no declared server.

*Case 5: orphaned server.* Remove the `mcp_toolset` object but keep the `github` server declaration. Expected result: rejection again, since each declared MCP server must be referenced by a toolset in `tools`.